Gabriel copies a scan command from a teammate's notes, but on his machine the command doesn't work. He installed the vulnerability scanner in Claude Code months ago, and he remembers switching off automatic updates at some point.

An outdated plugin is the first thing to rule out. When a command or option of the Claude Security plugin for Claude Code doesn't work, the check is whether the installed plugin is version 0.13.1 or later. That number refers to the plugin, not to Claude Code itself.

Claude Code updates the plugin automatically unless auto-update is turned off. Because Gabriel turned it off, his copy may be older than his teammate's. He checks the plugin's version, and if it is below 0.13.1, he updates the plugin himself and tries the command again.